Diego, a computer science student, set the environment variable a classmate gave him so that Claude would batch its tool calls into scripts. Claude Code started as usual and printed `it isn't open to your account yet`. He is about to write to support about his plan.

He should check his version first. The feature is Code Mode, an experimental Claude Code feature in which Claude writes JavaScript that makes tool calls, and it requires Claude Code v2.1.323 or later on either release channel, `stable` or `latest`. An older version starts without Code Mode, and it may or may not show that reason, so a silent start can have the same cause. Diego checks and updates:

```bash
claude --version
claude update
```

Some setups need a newer version than v2.1.323; a cloud provider, for example, needs v2.1.331 or later.